There is no need to wait for the first firing to learn how Claude Managed Agents (beta) read a cron schedule. The create call for a scheduled deployment returns an object with a `depl_`-prefixed `id`, a `status` such as `"active"`, a `paused_reason` such as `null`, and a `schedule` containing `last_run_at` and an array of next fire times. Those timestamps reflect the exact configured schedule, though actual execution is jittered and can come up to 9 minutes late. The array is `schedule.upcoming_runs_at`:

```json
"upcoming_runs_at": ["2026-05-09T00:00:00Z", "2026-05-16T00:00:00Z", "2026-05-23T00:00:00Z"]
```